**A named identity that is not a person, in the Claude API**

An organization can hold identities that belong to no human and consist only of a name and the organization they sit in. For these identities, authorization is kept on the things that point at them, which are federation rules. The Claude API calls this kind of pure identity a service account. The beta Update Service Account endpoint returns it as a `BetaServiceAccount` object, scoped to the caller's own organization.